# Comparison: the state supplement check and the promise check

Steps 4 and 5 of the handbook-updates skill, in Anthropic's employment-legal plugin, both deal with differences among states when an employee handbook changes. They examine different things.

| | State supplement impact (Step 4) | Promise check (Step 5) |
|---|---|---|
| Subject | Each state supplement on the configured list | What the old version promised |
| Concern | A supplement that is obsolete, wrong, incomplete or missing | A reduction in a promised benefit |
| Place in the output | A table with one row per state | A flag plus a jurisdictional risk note |

Step 4 draws its list from `~/.claude/plugins/config/claude-for-legal/employment-legal/CLAUDE.md`, the same file that supplies the handbook location and update cadence. For each supplement, Claude is told to ask whether it modifies the section under revision, whether the revision makes it obsolete, wrong or incomplete, and whether a state that previously needed no supplement now needs one. The output table shows the state, the current supplement, a status of still valid, obsolete or needs update, and an action of none, update or new supplement needed.

Step 5 rests on the skill's statement that some states treat handbook policies as contractual. For that reason the skill says cutting a benefit may take more than a document update. Advance notice or consideration may be needed, and in some cases the cut can't be made retroactively.

In the output template, both results sit after the change diff and the cross-reference impact table, and before the ready-to-publish checklist.